Between June and September 2025, one AI app-building platform multiplied its users by seven, while over 1,000 new paying subscribers signed up each day. Those figures come from Anthropic's Claude Platform case study, and the platform is Base44, which lets people who don't write code describe an app in natural language and receive a functional version of it.